**After upgrading Anthropic's AWS package for TypeScript, spans from the SDK started showing up next to our own traces. We never turned that on. Where do they come from, and can we switch them off?**

They come from native OpenTelemetry tracing, which version 0.8.0 (2026-10-14) of the AWS SDK package in Anthropic's TypeScript SDK repository (`packages/aws-sdk` in `anthropic-sdk-typescript`) added. If your app registers a global tracer provider, the SDK creates spans with it after you upgrade, and those spans are exported with the rest of your traces. Requests also get trace context headers from the global propagator.

There are two ways to disable it. Pass `openTelemetry: false` to the client, or set:

```
ANTHROPIC_OPEN_TELEMETRY=false
```